**Q: Aren't plugin skills in Claude Cowork fixed? /standup doesn't quite match how my team writes handoffs.**

They aren't fixed. In Claude Cowork, a plugin skill such as the Engineering plugin's `/standup` is a starting point. You can customize it with your own practices and expertise, or you can save work you've just completed as a skill of your own. After a task has produced the handoff you want, send a prompt like this:

```
Make what we've done in this task so far into a skill, or edit the /standup skill with my feedback.
```

It takes a few minutes of conversation, and from then on the skill runs with your standards.